**Can an alias or default fallback silently upgrade my structured outputs requests?**

*I figured that a model alias, or `fallbacks: "default"`, could land my schema requests on a post-5.5 Claude model without warning.*

Neither one does that. For a Claude API request with a structured outputs schema, a model alias won't carry it from a Claude 5.5-or-earlier model to a later model, and setting server-side fallback to `fallbacks: "default"` won't either. The earlier group consists of Claude Mythos Preview and all models with a version number of 5.5 or lower. If you do want a later model to handle the request, write its name explicitly in `model` or in a `fallbacks` entry. Those are the only two ways to make the move.